**Server-side fallback entries that carry no `speed`**

A fallback entry names a model that the Claude API tries after a refusal in server-side fallback. With `speed` left off the entry, the attempt runs fast, and is billed at fast speed, only if all three of these hold:

1. The request itself sets `speed: "fast"`.
2. You have fast mode on the entry's model.
3. That model's fast mode rate limit has not been reached.

Failing any one of them puts the attempt at standard speed.